`ant auth print-credentials`, run inside the `export` command, is the first thing to try when an `org:admin` token for a Claude Console organization stops working. The copy in `ANTHROPIC_AUTH_TOKEN` is short-lived, and nothing renews it in that variable. Once requests begin returning 401, run the line again, and it gets a new token if the old one has expired:

```bash
export ANTHROPIC_AUTH_TOKEN=$(ant auth print-credentials \
  --profile admin --access-token)
```

Here `admin` is the `ant` CLI profile used for the sign-in.